# Five terms on the Claude Opus 5.6 specification sheet

**Context window.** Claude Opus 5.6 (`claude-opus-5-6`) has a window of 1M tokens. How much text fits depends on the tokenizer, the component that splits text into tokens. Claude's current tokenizer arrived with Claude Opus 4.7, and on it 1M tokens comes to roughly 555k words, or 2.5M Unicode characters. Models older than that tokenizer fit about 750k words into the same token count, so word estimates made for them run too high.

**Max output.** The 128K-token figure for Claude Opus 5.6 is the limit on the synchronous Messages API. What comes back is text only, although the input can hold both text and images.

**Knowledge cutoff.** The reliable knowledge cutoff marks the date through which a model's knowledge is most extensive and dependable. It is October 2026 for Claude Opus 5.6, and the training data cutoff falls in the same month.

**Adaptive thinking.** In this mode the model decides for itself how much to think. Claude Opus 5.6 always has it on. The name is easy to confuse with *extended thinking*, which is the manual mode on earlier Claude models, where a developer sets `budget_tokens`.

**Effort.** The effort parameter steers adaptive thinking, which makes it the developer's control over thinking depth on Claude Opus 5.6. A Claude API request that leaves it unset gets `medium`.